**Decision guide: getting a Claude Managed Agents agent definition right**

This guide follows the API reference of launch-your-agent, the Claude Code skill in Anthropic's anthropics/launch-your-agent repository, through the choices made while creating and revising an agent.

**Does the agent need built-in tools?** Declare them through the toolset wrapper. Listing them one at a time, as in `{"type":"bash"}`, is what the skill identifies as the cause of a 400 error that mentions "tools" on agent creation. Where overrides are needed, add `configs` to the wrapper.

```json
"tools": [{"type": "agent_toolset_20260401"}]
```

**Does the agent call an MCP server using a credential stored in a vault?** Compare two values when authentication fails: the agent's `mcp_servers[].url` and the credential's `mcp_server_url`. They have to point at the same server. Case and a trailing slash are ignored in the match. A different subdomain, a non-default port or a different path breaks it, so a URL ending in `/sse` will not match one ending in `/mcp`. A bearer credential names its server like this:

```json
{"display_name":"Linear key","auth":{"type":"static_bearer","mcp_server_url":"https://mcp.linear.app/mcp","token":"..."}}
```

**Was an update to the agent rejected with a version conflict?** Fetch the agent again, take the `version` it now reports, and resend the update with that value.

**Is the agent ready for the founder to inspect?** Link straight to it in the Console. The skill marks this URL form as confirmed in use, with the workspace and the agent's ID filled in:

```
https://platform.claude.com/workspaces/<workspace>/agents/<AGENT_ID>
```